Fatima is writing a desktop wrapper that pipes a stream of user messages into Claude Code and reads the results back. She wants a sign that a message she wrote was picked up, and her current fix is a timer that assumes success after a short pause.

The `--replay-user-messages` flag gives her an acknowledgment. Claude Code re-emits user messages that arrive on stdin (standard input) back on stdout (standard output). Both directions must use the streaming JSON format, so the flag requires `--input-format stream-json` and `--output-format stream-json`:

```bash
claude -p --input-format stream-json --output-format stream-json --verbose --replay-user-messages
```

Her wrapper can match each echoed message against what it sent. The replay covers most user messages, not all of them, so her code should allow for a message that never gets echoed.